Claude is Anthropic's AI assistant for life and work, and it is not a bare language model. It is based on a large language model (LLM), an AI language model with many parameters, that received additional training. That model has already been fine-tuned to be a helpful assistant, and it was trained using RLHF, reinforcement learning from human feedback, a technique for making a model behave in ways consistent with human preferences.